# Worked example: MCP tool search on Google Cloud's Agent Platform, with and without a base URL

An administrator runs Claude Desktop on 3P (a third-party deployment) against Google Cloud's Agent Platform for two groups. She wants to know how MCP tool search, which loads MCP tool schemas on demand, behaves for each group and how to switch it off.

**Group A has no custom base URL and runs Claude Desktop 1.49585.0 or later.** Tool search is on by default, and on this provider it applies to Claude 4.5 and later models. To disable it, she sets `ENABLE_TOOL_SEARCH` to `false` in the `env` block of Claude Code managed settings on each device. New managed settings can replace Claude Desktop's policy, including the sandbox, so she follows the documented procedure "Add a key to Claude Code managed settings".

**Group B has a base URL that is a Private Service Connect name.** That name counts as Google's own host. In Claude Desktop 19.56994.0 or later, tool search and Claude Code's experimental beta features are on by default with it, and in earlier versions both are off by default. To disable them, she sets `toolSearchEnabled` to `false`. The key turns off tool search and the beta features together, apart from the provider's Auto mode review.

| Group | Base URL | Off switch |
|---|---|---|
| A | None | `ENABLE_TOOL_SEARCH` set to `false` |
| B | Google's host | `toolSearchEnabled` set to `false` |

Group B's rules would hold equally for Amazon Bedrock or Amazon Bedrock Mantle with a base URL at Amazon's host, including a VPC endpoint.